# Comparing Four Tool Calls in the LSEG Plugin's `/analyze-bond-basis` Command

The `/analyze-bond-basis` command of the partner-built LSEG Financial Analytics Plugin (in Anthropic's anthropics/financial-services repository) draws on LSEG tools for bond future pricing, bond pricing, yield curves and historical data. Once the future has been priced with `bond_future_price`, the command tells Claude to call four more tools, each keyed on a different input. CTD below means the cheapest-to-deliver bond.

| Tool | Called for | Purpose |
|---|---|---|
| `bond_price` | The CTD identifier returned by `bond_future_price` | Gross basis, invoice price, carry, net basis |
| `interest_rate_curve` | The future's currency | Repo proxy for the implied repo comparison |
| `tscc_historical_pricing_summaries` | Both the future and the CTD bond | Basis trend, volatility, historical range |
| `credit_curve` | The relevant sovereign | Sovereign credit context |

Each call has its own details. From `bond_price`, Claude extracts clean and dirty price, yield, duration, DV01, accrued interest and coupon before computing the basis figures. The `interest_rate_curve` tool is used in two stages, list and then calculate, and the short-end rate stands in for repo when the computed implied repo rate is set against market repo. The historical call has specified parameters, `tenor: "3M"` and `interval: "P1D"`. For `credit_curve`, the command's examples are "DE" when the contract is the Bund and "US" when it is a Treasury future.

The two curve tools are easy to confuse. One is selected by currency and feeds the repo comparison, while the other is selected by sovereign and supplies credit context. Knowledge of basis mechanics and trading strategies comes from a different place, the `bond-futures-basis` skill that the command points to.